**I'm new to Zoom's developer tools. My understanding is that a Video SDK session in my Flutter app is a different thing from a Zoom Meeting. Have I got that right?**

You have. The `zoom-video-sdk-flutter` skill, which belongs to the partner-built Zoom plugin for Claude in the anthropics/knowledge-work-plugins GitHub repository, puts it first among its core notes: "Video SDK sessions are custom sessions, not Zoom Meetings." That matches the skill's stated purpose, which is helping with Flutter apps that build custom real-time video session experiences on the Zoom Video SDK through the `flutter_zoom_videosdk` package.